To publish and manage a team's Spaces from Claude, a user connects an account with the service that does the publishing. The instruction in the Claude marketplace reads: "Connect your Spacefast account to publish and manage your team’s Spaces." It belongs to Spacefast, a plugin for publishing websites, dashboards, reports and small web tools, which calls the things a team manages "Spaces".